Pharmacy chains use a vendor's Claude-based assistant, whose requests contain protected health information (PHI). The vendor signed a Business Associate Agreement (BAA) with Anthropic and expects it to clear the way for letting each chain decide who keeps its safety data.

The feature in question is Enterprise Frontier Safeguards (EFS), which stores safety data in a bucket held by you or your customer; offering it to customers is in beta. On Claude Platform, accepting the EFS terms opens EFS only to organizations that don't process PHI. The BAA leaves that rule as it is, so accepting the terms gives this organization no access.

Moving clouds doesn't help either. For a company with a BAA, EFS is not currently available on Amazon Bedrock or on Claude Models on Google Cloud (Google managed).